Someone who wants Claude Managed Agents tool calls to run in an NVIDIA OpenShell sandbox on their own hardware has a sequence of jobs to do: check the host, install OpenShell, create an agent and an environment, try a first session, verify that the policy held, and then adapt `policy.yaml` to their own agent. The anthropics/claude-quickstarts repository has a guided walkthrough for exactly this sequence. It is the skill named `openshell-sandbox`, stored in the file `managed-agents/self-hosted-sandboxes/openshell/setup-skill.md`.